**`EUNKNOWN` when starting a background session on Windows**

`EUNKNOWN` is how Claude Code on Windows reports that the system refused to start a program and returned an error code with no standard name. It appears when a background session is started with `/background` or `claude --bg`:

```text
Couldn't reach the background service (spawn background service: EUNKNOWN: unknown error, uv_spawn) — run 'claude daemon status'
```

Some accounts see `daemon` where this message says `background service`. The usual trigger is a software restriction policy, such as Group Policy or AppLocker, that blocks the program being started.